**Now that the Anthropic managed Claude offering exists on Google Cloud, I assume there's no reason left to pick the Google managed one?**

Anthropic says otherwise. In its October 22, 2026 announcement, it stated that Claude Models on Google Cloud (Google managed) remains the best choice for three groups of customers: those who need Google Cloud as the data processor, those with strict regional data residency requirements, and those who want native Google Cloud integrations like Model Armor or Agent Engine. Claude Models on Google Cloud (Anthropic managed) serves a different goal, namely full Claude Platform feature parity accessed through Google Cloud, with Anthropic operating the service and acting as the data processor.